The Revenue & EPS chart in the report template of S&P Global's earnings-preview-beta skill combines bars and a line over 8 quarters of data. Quarterly revenue appears as bars on the left y-axis, while diluted EPS (earnings per share) runs as a line on the right y-axis, with quarter labels such as "Q1 FY24". Its companion, the margin trend chart, is a dual line chart of gross margin % and operating margin %, with y-axis percentages shown to 1 decimal place. The template builds the two charts with these helpers:

```js
function createRevEpsChart(canvasId, labels, revenueData, epsData, revLabel)
function createMarginChart(canvasId, labels, grossMargins, opMargins)
```